**Matching a restriction to its Claude Code setting**

An administrator who wants to limit Claude Code on developers' computers can start from the goal and pick the setting:

- Limiting plugin sources: a marketplace allowlist or blocklist
- Limiting the MCP servers that load: managed MCP configuration, for instance an allowlist of servers
- Limiting hooks and mods from developers or their plugins: `allowManagedHooksOnly`, followed by a check of what keeps running
- Limiting the hosts that sandboxed shell commands contact: required Bash sandboxing plus a locked allowed-hosts list
- Limiting the commands Claude executes: permission rules

All five belong in Claude Code's managed settings.